**Q: True or false: as long as the TLS certificate is valid, a Claude Enterprise MCP tunnel keeps passing requests?**

False. The server certificate is only one of three credentials in the tunnel stack (the software you deploy to run the tunnel) that carry an expiry date. The other two are the connect token and the certificate authority (CA). When any one of the three expires, requests through the tunnel fail, regardless of how much time the other two have left. A fresh server certificate won't help if the connect token ran out yesterday, and a new connect token won't help if the CA has lapsed. Treat them as three separate deadlines and set a reminder for each: connect token, server certificate and CA.